Holding the direct ask (buy, book, sign up) until the final step is how one suggested 4-6 email, 3-4 week sequence is built. Before it come educational content that leads with value, identification of the pain point, positioning of the solution with proof, social proof and results, and a soft call to action offering a trial, demo or resource. This order defines the lead nurture template, an adaptable framework in the email-sequence skill of Anthropic's Marketing plugin.